A freelance researcher builds a local helper so Claude can tidy her notes folder while she browses articles with it. She wonders why she should bother checking the arguments her tools receive, since they come from an assistant she trusts rather than from a stranger.

The security reference of the `build-mcpb` skill, in Anthropic's `mcp-server-dev` plugin, addresses this case for local MCP servers, programs on the user's machine that expose tools to Claude. It says tool inputs are untrusted even though they come from an AI the user trusts. The risk it names is prompt injection: a prompt-injected web page can make Claude call a tool such as `delete_file` with a path the developer didn't intend. Since an MCPB server has no sandbox and runs with her full privileges, her handlers must validate each input themselves.